**Odd one. The last grader explanation lists a gap in my spreadsheet, the result was `max_iterations_reached`, yet the final file seems to have that gap fixed. How, if the loop had run out?**

Running out of iterations ends the grading, and it doesn't always end the work. In Claude Managed Agents (beta), an outcome cycles through iterate, grade and revise up to `max_iterations` (default 3, maximum 20). When `span.outcome_evaluation_end` reports `max_iterations_reached`, the agent may still run one final revision before the session goes `idle`. No grader cycle follows that revision.

Your last `explanation` can therefore describe an earlier version than the file you opened. Wait for `idle` before collecting the deliverable, and check it against the rubric yourself, since any final changes were never scored.